**A scripted run on a Mac fails once**

Nadia generates a weekly report on her Mac with `claude -p`, Claude Code's non-interactive mode, which pulls data from an MCP server she signed in to earlier. This week's log shows:

```text
A request to MCP server "<name>" was sent without your stored credentials, so the server rejected it. The credentials are available now. Try again.
```

This is a timing effect in `claude -p` and Agent SDK runs on macOS. The keychain can become readable after a request has already gone out without the stored sign-in, and that request fails with this message. Since the credentials are now available, Nadia runs the `claude -p` command again.

Older logs may look different. Before v2.1.307, a `claude -p` or Agent SDK run on a Mac with a locked login keychain reported the server as needing authentication instead.